**Three stores compared: inbox, timers and memory**

Anthropic's guide "Building always-on agents" (November 13, 2026) gives three primitives of an always-on agent their own storage. An always-on agent is one that runs indefinitely and works in brief, separate periods called runs.

| Store | What it holds | Typical storage |
|---|---|---|
| Event inbox | Events that are ready to be worked on | A relational database, one new row per event |
| Timers | Follow-ups and schedules | Usually another database table |
| Memory | What the agent can't look up again | Usually a database or an object store |

The inbox should track each event's status, and unique identifiers from the event's source allow duplicates to be dropped. One inbox per user is the recommended start, with further splitting when more parallelism is needed.

Timers are kept apart because the inbox should contain only work that is ready. A follow-up is a deadline the agent sets for itself, such as checking in on a reply. A schedule recurs on a known cadence, as a daily newsletter does. Both can share a similar schema, though a schedule must also track its recurrence. Timers and the inbox together let the agent be proactive.

Memory supplies continuity across disjointed runs. Claude Code's auto memory and the Messages API's memory tool implement it as a directory of files. For an always-on agent, the directories should map to durable storage so that memories outlive the worker, the service that starts runs. The guide's rule of thumb limits the contents: when something already lives in another system, such as an issue tracker, a pointer should be saved instead.